A disk failure forces a library-software vendor to roll its server's database back to Monday's backup. On Tuesday, an engineer had frozen a catalog-deduplication agent that was merging the wrong books. The two events interact badly. On a self-hosted Claude Managed Agents server, restoring the database discards any pause request or forced stop that is more recent than the backup, which means the affected agents can work again.

Whoever performs a restore should therefore know which pauses and forced stops came after the backup was taken and shouldn't count on them to survive. The agent's `status.type` shows whether it is `paused`, and this Python SDK call prints it:

```python
client = Anthropic()

agent = client.beta.agents.retrieve("agent_local_011CYm1BLqPXpQRk5khsSXrs")
print(agent.to_dict().get("status"))
```